**Customize** is the sidebar entry in the Claude apps for managing connectors, skills, and plugins, and it's reachable at claude.ai/customize. Connectors link Claude to apps such as Gmail or Slack, skills are written steps for how you like a task done, and plugins bundle skills and connectors for a role. Not every sidebar shows **Customize**. If yours displays **Plugins** or **Explore** instead, manage the same three things from that entry.